While drafting an internal wiki page for a food-truck network's Claude ordering bot, a developer writes that the role named `transcripts` "reads and writes transcripts." Half of that sentence is wrong.

The role is one of seven IAM roles that give Anthropic access to an Amazon S3 bucket used for customer-owned storage, part of Enterprise Frontier Safeguards (EFS, in beta). Through `transcripts`, Anthropic writes Transcripts under the `transcripts/` prefix. The role can also list their versions and permanently delete them. Reading a Transcript is not among its permissions.

The `review` role, which handles Safety Cases and related records under its own prefixes, cannot read a Transcript either. A corrected wiki line would say: `transcripts` writes Transcripts and can list and permanently delete their versions, and neither it nor `review` can read them.